An operations lead at a research boutique keeps a short inventory of every plugin her team adds to Claude. For each one she records which tools the marketplace page lists, so colleagues know what they are installing.

When a teammate asks about Canary Data, she opens its page on the Claude marketplace and looks under the Tools heading. It names a single tool:

```
new_accounting_issue
```

That is the only entry she copies into her inventory for Canary Data. For context she adds the plugin's own description from the listing: it is for generating investment ideas and analyzing any publicly traded business within Claude, using proprietary Canary datasets, intelligence and synthesis. She notes the identifier exactly as written, with underscores and lowercase letters, so it matches the marketplace page.